Priya, a high school chemistry teacher, was told by a colleague that Claude can keep standing preferences for every chat. She has looked through the chat window and cannot find where to type them.

The setting is called Instructions for Claude, and it is account-wide. To reach it:

1. Click your initials in the lower left corner.
2. Select "Settings," then "Your Claude."
3. Write your instructions under "Instructions."

If her screen shows the older Settings layout, the labels differ. There the path is "Settings," then "Account," and the field is named "Instructions for Claude."

Once Priya describes her preferences in that field, they are applied to all of her conversations with Claude.